# claude.ai connectors and exclusive control in Claude Code

An administrator who deploys `managed-mcp.json` gives that file exclusive control over the MCP servers Claude Code loads. One default effect is that the claude.ai connectors Claude Code fetches for itself are suppressed. The suppression includes connectors that an administrator set up for the whole organization in the claude.ai admin console.

A managed setting reverses this:

```json
{
  "allowAllClaudeAiMcps": true
}
```

With the value on, Claude Code loads the servers in `managed-mcp.json` together with the same claude.ai connectors it would have loaded had the file never been deployed. Allowlists and denylists continue to filter those connectors, so a particular one can be shut out with `deniedMcpServers`. The setting is narrow: it concerns only connectors that Claude Code fetches itself, and servers supplied by plugins remain suppressed.

Where the key is placed determines whether it works. Claude Code honors `allowAllClaudeAiMcps` in admin-controlled policy tiers only, which are server-managed settings, an MDM-deployed plist or HKLM registry key, and a system `managed-settings.json` file. In user or project settings the key does nothing, which prevents users from restoring connectors that exclusive control removed.

Two kinds of session get their connectors by a different route. In a cloud session, a `managed-mcp.json` on the host that runs it, such as a self-hosted runner host, suppresses the session's connectors regardless of `allowAllClaudeAiMcps`. In the Claude desktop app, the connectors that the app delivers to its local and SSH sessions are beyond the reach of any `managed-mcp.json`.